**Q: What steps does crm-autopilot go through when cleaning up a deal?**

In the worked example for crm-autopilot, a skill in Anthropic's Small Business plugin, the cleanup path has six steps:

1. Identify intent (a cleanup, scoped to one named deal).
2. Gather context from the HubSpot deal record, email and calendar.
3. Resolve the deal and the contacts involved.
4. Walk the cleanup checklist, producing a review list without writing anything.
5. Stop at an approval gate and wait for the user's reply.
6. Execute the items the user approved.

After the sixth step, the skill gives a report of what it wrote to HubSpot. The example's trigger is the request "Clean up the Acme Q2 Expansion deal."